A newsroom developer named Luca is trying out a fact-gathering agent. During the trial he wants its web searches to wait for confirmation instead of running straight away.

The agent is a Managed Agents agent on Amazon Bedrock, declared with `anthropic_beta_bedrock_agent` in the Anthropic Terraform provider. The setting he needs is `permission_policy`, which controls whether a tool's calls are auto-approved or require confirmation. Both the `web_search` config and the `write` config under `tools.agent_toolset_20260401.configs` have one.

For `web_search`, the policy offers three options: `always_allow`, `always_ask` and `auto`. None of them has nested attributes, so an option is written as an empty object.

```terraform
web_search = {
  permission_policy = { always_ask = {} }
}
```

To change the policy after the trial, Luca replaces `always_ask` with `always_allow` or `auto` in the same position.